**I set `skills` and also passed my own `tools` list in the Claude Agent SDK. Now Claude never invokes a skill. Do I have to add each skill to `allowedTools` by hand?**

No, that part is handled for you. Setting the `skills` option makes the SDK add the skills you enable to `allowedTools` automatically. The likely cause is the `tools` list. When you pass an explicit `tools` list, it has to include `"Skill"`, the tool Claude uses to invoke Agent Skills. A TypeScript configuration with it in place:

```typescript
const options = {
  skills: ["pdf", "docx"],
  tools: ["Read", "Skill"]
};
```

This requirement applies when you supply `tools` explicitly. The automatic `allowedTools` update doesn't remove the need for `"Skill"` in that list.